Each Monday, an engineering manager named Grace opens Claude Code and types the same request for a summary of outdated dependencies. A calendar reminder is the only thing that keeps the habit alive, and she missed it twice last month.

Cloud scheduled tasks fit this chore, and Claude Code manages them with `/schedule [description]`. The command creates, updates, lists, or runs these tasks. Grace describes what she wants, and Claude walks her through the setup conversationally.

```
/schedule summarize outdated dependencies every Monday
```

Later she can use the same command to change the task, see which tasks exist, or run one. She can also ask about a scheduled task's recent runs. Cloud scheduled tasks were formerly called routines, which explains the alias: `/routines` reaches the same command as `/schedule`.